Theo, a video editor on a Mac, had been saving his own notes inside a plugin's folder because it was convenient. Now he can't find them, and he asks the studio's IT contact whether they are gone.

There is a place to check. For third-party (3P) deployments, Claude Desktop v20.24353.0 (2027-01-05) changed how long certain plugin copies are kept on Macs: copies that were last used before January 15 stay until March 15 in this folder:

```
~/Library/Caches/claude-hostloop-plugins
```

A user who misses files that they kept in a plugin's folder should look there. Theo opens the folder, looks for the copy of his plugin, and moves his notes somewhere of his own before March 15.